Marcus, a finance analyst at a regional furniture retailer, needs two things from the HR system for the budget model. One is a report that the HR team built and saved months ago. The other is a cut of employee data that nobody has ever set up as a report.

The BambooHR connection to Claude, available from the Claude marketplace, covers both cases. Claude can run reports saved in BambooHR, and it can build ad hoc queries, meaning one-off queries made for a particular question, against the company's employee data. For the first need, Marcus asks Claude to run the saved report. For the second, he describes the data he wants and Claude builds a query for it. Both kinds of request run as the BambooHR user who made the connection and operate under that account's access.